**Briefing: the GrowSurf plugin for Claude**

GrowSurf appears among the plugins in the Claude marketplace, where its one-line description reads: "Build and manage GrowSurf referral and affiliate programs with Claude." The plugin gives Claude a set of tools, all named with the prefix `growsurf_`, for working on programs held in a user's GrowSurf account.

*Scope.* The marketplace listing names six jobs that Claude can take on through the plugin. Claude can set up a draft program and configure its rewards. It can manage the program's participants. It can track referrals and affiliate sales, read analytics, and troubleshoot referral tracking. These are the listing's own claims about the plugin.

*Access.* Two steps come before any of that work. The user connects their GrowSurf account, a connection that the listing describes as secure, and then chooses which program to work with.

*Caution.* The page carries a warning to use plugins only from developers the user trusts. Its stated reason is that Anthropic has no control over which tools developers make available. Anthropic also cannot verify that those tools will work as intended or that they won't change. A team deciding whether to add GrowSurf to Claude is therefore relying on its own trust in the plugin's developer.